A few days was enough, according to Datadog's Sesh Nalla, to get a fully functional streaming system comparable to Kafka, and when Datadog shadowed it the team saw opportunities where it could be 2x to 5x cheaper. Claude Code had done most of the building under one person's direction. The speed did not carry over to production readiness, which needed operational hardening over time by more than one person, and the rollout was unfinished on July 21, 2026. The service is called Helix.